`getMeetingDetails(meetingId, accessToken)` is the sample function with which the partner-built Zoom plugin's meeting-details-with-events guide, in anthropics/knowledge-work-plugins, retrieves a meeting. It uses the axios library to send a GET request to `https://api.zoom.us/v2/meetings/{meetingId}`. Its second argument must be a valid OAuth access token, which goes into an `Authorization: Bearer` header. The request inside the function reads:

```javascript
const response = await axios.get(
  `https://api.zoom.us/v2/meetings/${meetingId}`,
  {
    headers: {
      'Authorization': `Bearer ${accessToken}`
    }
  }
);
```